The canvas-design skill in Anthropic's anthropics/skills repository has Claude write a design philosophy (an aesthetic movement) and then express it in artifacts that are 90% visual design and 10% essential text. The philosophy itself must emphasize four things: visual expression, spatial communication, artistic interpretation and minimal words. The skill sums up the principle in one line: "Information lives in design, not paragraphs."